A request that worked with `web_search_20250305` can fail validation after its tool type changes to `web_search_20260209`, if the chosen Claude model lacks programmatic tool calling support. The reason is a changed default in the Claude API. Older web search and web fetch versions allow direct calls from Claude unless told otherwise, but the `_20260209` versions allow only the code execution caller. The error message states the fix, which is adding `allowed_callers: ["direct"]` to the tool definition.